**Clearing a crowded Claude project list without deleting**

Over time, a Claude user's list of projects can fill up with finished work and with efforts set aside for now. Some of those may still be needed for reference later, such as a completed report whose chats explain earlier decisions. Claude's tool for tidying the list in this situation is the archive option, which moves such projects to the bottom of the main list.